A 404 turns up in the logs of a yacht-maintenance advisor right after a long conversation was summarized. The code always continues from the `id` of the latest response, and this time that `id` leads nowhere.

The advisor runs message threads with the beta threshold compaction edit `compact_20260112` (available for threads on the Claude API, Claude Platform on AWS, and Claude in Microsoft Foundry). When a thread reaches its trigger, the API keeps neither the response holding the `compaction` block nor the messages of that request, so continuing from that response fails with 404. Threads are append-only as well, which rules out swapping earlier turns for the summary.

The code should start a new thread from the summary. One caution applies with async tools: if a tool call is still running, the new thread cannot accept its later results.